**Controlling job failure and suggested fixes in Claude Security CI scans**

Suggested fixes can be split off from the scan itself in the Claude Security plugin's GitHub Action. A second job that is given the first job's `report` output, through the input also called `report`, drafts and posts fixes and nothing else. This arrangement is `suggest_patches: later`; `false` omits fixes, and the default is `true`. Whether findings turn the job red is a choice among `confident-high`, `high` (the default), `medium`, `any` and `never`, made in `fail_on`. Scheduled and manual runs inherit that choice unless `scheduled_fail_on` is set.

```yaml
        with:
          fail_on: medium
          scheduled_fail_on: never
```